**Worked Example: Pairing Claude Skills with MCP Connectors**

Priya manages a product team that keeps specifications in Notion and tracks work in Linear. She wants Claude to help with both, in the team's own style. Her setup uses two capabilities. MCP (Model Context Protocol) connects Claude to external services and data sources. Skills are folders of instructions, scripts, and resources that give Claude procedural knowledge, meaning how to carry out a specific task or workflow.

**Looking for something ready-made.** Priya opens the skills page in Claude, clicks "+", and selects "Browse skills" to bring up the directory. The Skills Directory features partner skills, which are professionally built by companies such as Notion, Figma, and Atlassian. Each is designed to work with that partner's MCP connector.

**The Notion side.** Because Notion is one of those partners, she pairs a Notion partner skill with Notion's MCP connector. The connector gives Claude access to the tools, and the skill teaches Claude how to use them effectively. Together they form an integrated workflow.

**The Linear side.** Her team has its own conventions for how tasks are written, and only the team knows them. This calls for a custom skill, the type that a user or organization creates for specialized, domain-specific work. Creating tasks in JIRA, Asana, or Linear according to team conventions is a typical custom skill workflow, so Priya writes the conventions down as one. The skill describes the procedure, while reaching an external service remains the job of an MCP connection.

**Next candidates.** She plans further custom skills for meeting note structure and company email templates.